# How to manage digital signage with the Zoom Rooms Content API

The Zoom Rooms Content endpoints, as inventoried in the `rooms.md` reference of the Zoom plugin for Claude (anthropics/knowledge-work-plugins), handle signage as content items, folders and playlists. Prefix each path with `https://api.zoom.us/v2`.

**Add content.** The path depends on the kind of content. A URL goes to the contents collection through the operation `AddadigitalsignageURL`, while an image or video goes to a file endpoint outside the `/rooms` prefix.

```
POST /rooms/content/digital_signage/contents
POST /zrdigitalsignage/files
```

To update an image or video file, send `PUT /zrdigitalsignage/files`. Background images have a matching pair, `POST` and `PUT` on `/zrbackground/files`.

**Review items.** `GET /rooms/content/digital_signage/contents` lists content items. For one item, use `/rooms/content/digital_signage/contents/{contentId}` with `GET` to fetch it, `PATCH` to update its attributes or `DELETE` to remove it.

**Work with folders.** Create one with `POST /rooms/content/digital_signage/folders`. Get, update or delete it with `GET`, `PATCH` or `DELETE` on `/rooms/content/digital_signage/folders/{folderId}`.

**Manage playlists.** Digital Signage library playlists live at `/rooms/content/digital_signage/playlists`, where `POST` adds one and `GET` lists them. Appending `/{playlistId}` gives `GET`, `PATCH` and `DELETE` for a single playlist. Its content items and its published rooms are updated separately:

```
PUT /rooms/content/digital_signage/playlists/{playlistId}/contents
PUT /rooms/content/digital_signage/playlists/{playlistId}/rooms
```

A `GET` on either path reads the same thing. Scope names are defined per operation, so check the Zoom API Hub operation page for the exact scopes before implementing any of these calls.